A team running a sports-recap generator on a 0.x Python client for Claude sees two newer major versions, 1.x and 2.x. Their lead asks whether both belong to one upgrade ticket.

They are separate pieces of work, because the two majors of the `anthropic` Python SDK send different Claude API versions. Version 1.x sends API version `2023-06-01`, while 2.x sends `2026-10-21`. Moving to 2.x is an API-version migration with its own procedure. The 0.x to 1.x upgrade stops at 1.x and is deliberately small: it removes long-deprecated surface, switches the HTTP layer from `httpx` to `httpx2`, and requires Python 3.10.

If the team wants to keep sending `2023-06-01`, it targets the newest published 1.x release and files any move to 2.x as its own ticket.